**My timing logs suggest `web_fetch` only starts after my slow database lookup tool finishes, even though Claude requested both at once. Shouldn't they run in parallel?**

Your logs are right, and the ordering is by design. `web_fetch` is a server tool, which the Claude API executes itself. Your lookup is a client tool, which your own code executes. If one group of parallel tool calls contains both kinds, the API leaves the server tool unrun and returns at once with `stop_reason: "tool_use"`, giving your code the first turn. The response shows the `server_tool_use` block with no result. The fetch happens on your next request, after you deliver the `tool_result` blocks for the client calls.